Someone who wants a colleague or friend to read a conversation they had with Claude can do it by making a shareable snapshot. The snapshot is reached through a direct link that the user sends on. Until that step is taken, the conversation stays visible only as a private chat, since privacy is the starting state for every chat with Claude. This feature is called sharing a chat.